**Q: We use a model older than Claude 4.5. Requests fail validation when the prompt fits but `max_tokens` pushes the total over the window. Any way to let them run?**

Send the `model-context-window-exceeded-2025-08-26` beta header. By default, the Claude API returns a validation error on models earlier than Claude 4.5 whenever input tokens plus `max_tokens` exceed the context window size. The header opts those models in to the behavior that Claude 4.5 models and newer have without it: the request is accepted, and generation that reaches the limit stops with `stop_reason: "model_context_window_exceeded"`.

One case stays the same on every model. If the input alone is larger than the context window, the API returns a 400 `invalid_request_error` with "prompt is too long".